A `reason_code` explains an `ask` or `deny` outcome under the `auto` permission policy in Claude Managed Agents (beta):

- `ask` with `indeterminate`: the server reached no determination and paused the call for your approval.
- `deny` with `high_risk`: the server evaluated the call as high-risk.
- `deny` with `indeterminate`: the server denied the call without a determination, such as when the organization is out of credits or at a spend limit.

Branch on the code and keep it in audit records; do not display it to end users.